**Languages supported by Claude's voice mode**

Voice mode, Claude's spoken conversation feature, supports 50 languages on all plans, on Claude Mobile, Claude Desktop, and the web. All except English are in beta. The languages are Amharic, Arabic, Belarusian, Bosnian, Bulgarian, Cantonese, Catalan, Chinese (Mandarin), Croatian, Czech, Danish, Dutch, Egyptian Arabic, English, Estonian, Finnish, French, German, Greek, Hebrew, Hindi, Hungarian, Indonesian, Italian, Japanese, Kannada, Korean, Latvian, Macedonian, Malay, Marathi, Norwegian, Persian, Polish, Portuguese, Romanian, Russian, Serbian, Slovak, Slovenian, Spanish, Swahili, Swedish, Tagalog, Tamil, Telugu, Thai, Turkish, Ukrainian, and Urdu.